**Spot the errors: repairing a link-status command**

A developer wants to know whether customer profile `uprof_01HV9Z` is linked to their Claude Platform OAuth app (a Beta Service whose parameters can change). Their first attempt:

```bash
curl "https://api.anthropic.com/v1/user_profiles/ocon_01HV9Z" \
  -H "authorization: Bearer $ANTHROPIC_AUTH_TOKEN" \
  -H "anthropic-version: 2026-10-21"
```

It has three faults.

1. **Wrong ID in the path.** `ocon_…` identifies a connection. The path takes the user profile ID, `uprof_…`.
2. **No app named.** The app's client ID goes in the `oauth_app_id` query parameter, and the status returned describes the profile's connection to that app.
3. **No beta header.** The call needs `anthropic-beta: user-profiles-search-2026-08-30`.

The repaired version:

```bash
curl "https://api.anthropic.com/v1/user_profiles/uprof_01HV9Z?oauth_app_id=clid_01ABcDeFgHiJkLmNoPqRsTuV" \
  -H "authorization: Bearer $ANTHROPIC_AUTH_TOKEN" \
  -H "anthropic-version: 2026-10-21" \
  -H "anthropic-beta: user-profiles-search-2026-08-30"
```

Three further mistakes wouldn't be visible in the command text.

**The token's owner.** It must be the access token of the app's operator service account, which the workload gets through Workload Identity Federation. The rule behind it must carry `workspace:developer`, the default scope.

**The variable's reach.** `ANTHROPIC_AUTH_TOKEN` belongs only in the place where cURL runs. The Anthropic SDK and CLI would take that token in place of federation.

**Over-reading the answer.** `connection_status.type` comes back as `connected`, `disconnected` or `not_connected`. The first value means that a connection is active, and it still doesn't assure that a given request bills the customer. Each customer-billed request needs handling for the `403` codes and the two `402` billing errors.

Switching to an SDK call isn't a fix for any of this. The SDK doesn't send `oauth_app_id`, which is why the check is made over plain HTTP.